Devon built a library assistant on the Messages API with two functions, one that searches the catalog and one that looks up a patron's loans. When someone asks which books they have checked out, Claude sometimes searches the catalog instead. Each function carries only a short label such as "Searches books."

The place to work is the tool description, the text a developer writes for each tool. In tool use with the Messages API, a description should tell Claude when to use that tool. Devon can rewrite the loans description to say it's for questions about items a patron currently has borrowed, and the catalog description to say it's for finding titles. The Claude Academy course "Tool use with the Messages API" teaches this skill.